A backend engineer at a travel startup is writing typed models for the data her company pulls about Claude budget raises. One piece of that data says how each ask was settled, and she wants to know whether it always has the same shape or whether her parser must branch.

It must branch. The Claude API's `SpendLimitIncreaseRequestResolution` type describes how a spend limit increase request was resolved, and it is a union of two types:

```
SpendLimitIncreaseRequestResolution = SpendLimitIncreaseRequestDecisionResolution or SpendLimitIncreaseRequestAutoApprovalResolution
```

The two kinds of resolution are `decision` and `auto_approval`. The second covers requests approved automatically under the organization's auto-approval setting, and the first covers every other resolution. Her models therefore need one case for `SpendLimitIncreaseRequestDecisionResolution` and another for `SpendLimitIncreaseRequestAutoApprovalResolution`.